**The weekly retro on a human-agent team**

The weekly retro is the last item in Claude Academy's getting-started checklist for human-agent teams, and its purpose is to improve the team's process. At the end of every week, agents and humans both share what's working and what requires adjustment. The team also asks its agents to save what was shared so that other agents can use it later.